The "last active" column in an auction house's admin panel sometimes trails what an employee is visibly doing in Cowork. Opening the detail view shows a later time.

Both values are `updated_at`, the UTC timestamp of a session's last call, from the Claude Enterprise Compliance API endpoints for local sessions (conversations on users' machines). On the list endpoint it is a lower bound. For a session still active at a page boundary, or at the upper end of a `created_at` window, it can momentarily lag the true last activity. Retrieving the session with `GET /v1/compliance/apps/sessions/local/{session_id}`, or retrieving its messages, always reflects the exact latest retained call.

The panel should fetch the session when it needs an exact time. For the sync behind it, a periodic reconciliation pass over an older window is more thorough than widening the overlap of `updated_at.gte` polling.